**Tree-Structured Planning plugin: does it only read plans, or can the coding agent write progress back too?**

It can do both. The Tree-Structured Planning plugin, listed in the Claude marketplace on claude.com and made by Tree-Structured Planning, integrates Tree-Structured Planning (TSP) with coding agents. Its listing names four capabilities. A coding agent can read TSP plans, route implementation work, record progress back to the canvas, and reverse-map code to its governing nodes. Recording progress to the canvas is the write-back you asked about. Reverse-mapping starts from the code and traces it to the nodes that govern it. The listing points to https://treestructuredplanning.com for more information about TSP.